A completed run and a timed-out run differ in shape when Claude Managed Agents (beta) reports the end of a workflow run, the execution of an agent-written program. Completion is the single-field object `{"type": "completed"}`. A timeout nests an error object with its own type and a message:

```json
{"type": "error", "error": {"type": "timeout_error", "message": "..."}}
```

You can safely write that `message` to your logs. Either object is found in the `result` field of the run's final event, `workflow_run.status_ended`.